**Reading the outcome of a closed Safety Case**

*How do I tell from the file why an Enterprise Frontier Safeguards case closed?*

Look at `status.reason`. In Enterprise Frontier Safeguards (beta on Claude Platform), a Safety Case file's `status.type` is `open` or `closed`, and `status.reason` appears only in a closed file:

```json
"status": { "type": "closed", "reason": { "type": "responded" } }
```

`responded` means Anthropic has your response. `window_ended` means there was no valid response within 7 calendar days of `created_at`. `ended_by_anthropic` means Anthropic ended the case before those 7 days ran out. The reason can also be `null`, when Anthropic gave none, so check for that before reading `type`. Anthropic can add values, and your code should tolerate ones it doesn't recognize.